**Our company wraps every Claude Code launch in its own launcher program. Will Code sessions in Claude Desktop on 3P respect that?**

They can, on the right platforms. A corporate launcher is the program your organization uses to start Claude Code, and Claude Desktop on 3P can be set up to start its Code sessions through it. That works for sessions running on a macOS or Linux device and for sessions on a macOS or Linux host reached over SSH.

Three kinds of session start without a launcher: one on a Windows device itself, one in WSL, and one on a Windows host over SSH. A Windows laptop that connects over SSH to a macOS or Linux host can still use that host's launcher.